A channel rule in Claude Tag is a bundle, meaning a group of access for Claude such as connector credentials, that an Owner applies to a channel name pattern. The rule reaches every channel whose name matches, either in all of Slack or within one workspace. Matching isn't limited to channels that exist when the rule is made: a channel created later, or renamed later so that it fits the pattern, receives the bundle's access as well.